**Building a Claude Office add-in manifest with no gateway token**

To have Excel, Word and PowerPoint users reach an LLM gateway using their Microsoft Entra token, an admin supplies five keys: the gateway's URL, `entra_sso=1`, the client app's GUID, an `api://` scope on the resource app, and `gateway_auth_source=entra`. No `gateway_token` appears among them. The keys follow the `office` host argument and the output file name `manifest.xml`:

```bash
node "${CLAUDE_PLUGIN_ROOT}/scripts/build-manifest.mjs" office manifest.xml \
  gateway_url=<your gateway URL> entra_sso=1 \
  graph_client_id=<client-app-guid> \
  entra_scope=api://<resource-app-guid>/access_as_user \
  gateway_auth_source=entra
```

The script being run is `build-manifest.mjs`, the Claude Office add-in's manifest generator in the `claude-for-msft-365-install` plugin.